**Uploading a Plugin's files from the command line**

To publish an organization-owned Plugin and its first version from a shell, a Claude Enterprise administrator sends the files, which must include the manifest `.claude-plugin/plugin.json`, as a multipart request. `$ANTHROPIC_API_KEY` has to hold an Admin API key scoped with `write:plugins`.

```bash
curl https://api.anthropic.com/v1/organizations/plugins \
    -H 'Content-Type: multipart/form-data' \
    -H 'anthropic-version: 2026-10-21' \
    -H "Authorization: Bearer $ANTHROPIC_API_KEY" \
    -F 'files[]=@/path/to/file'
```

The `-F` part is named `files[]`, as the Create Plugin endpoint requires.